`results.jsonl`, the file holding one JSON object per case in a Claude app eval, should grow row by row during a run. The eval runner writes a case's row as soon as that case completes, and does not collect all rows for a single batch write at the end. If the run crashes midway, the cases that had finished are already on disk.